**Configuration warnings from keys added too early**

A configuration warning at every launch of Claude Desktop, or a managed configuration that the app rejects while also ignoring the device's own configuration, can result from sending the automatic restart keys to a version that doesn't support them. In a third-party (3P) deployment the order matters: first get devices onto a supporting version, then add the keys. The two keys in question are `installedUpdateEnforcementEnabled`, which turns the restart on, and `installedUpdateEnforcementHours`, which sets how long the app waits.